**Q: Claude API federation worked for us until a teammate attached a second user-assigned identity. Now the token request itself errors out. Why?**

The request no longer says which managed identity to use. When an Azure resource has more than one user-assigned identity, add `client_id=<IDENTITY_CLIENT_ID>` to the token request to select one. Azure recommends always specifying it.

An outright failure is what happens when the resource has no system-assigned identity: the request without `client_id` breaks as soon as a second user-assigned identity is attached. With a system-assigned identity enabled, the symptom is quieter. The request silently falls back to that identity, and the resulting Microsoft Entra ID token then fails the `oid` match in your Anthropic federation rule for Workload Identity Federation (WIF).